**I've been calling `analytics.connectors.list` to get our organization's connectors. Is that the right TypeScript call for the connector objects themselves?**

It isn't. In the Anthropic TypeScript SDK, `client.beta.organization.analytics.connectors.list` returns a `BetaAnalyticsConnectorActivitiesPageCursor`. The connectors themselves are read through another beta resource, `client.beta.organization.connectors`:

```ts
client.beta.organization.connectors.retrieve(connectorID, { ...params })
// -> BetaConnector

client.beta.organization.connectors.list({ ...params })
// -> BetaConnectorsPageCursor
```

`retrieve` fetches one connector by its ID with GET /v1/organizations/connectors/{connector_id} and returns a `BetaConnector`. `list` sends GET /v1/organizations/connectors and returns a `BetaConnectorsPageCursor` of the organization's connectors.